# Schema sketch: what a platform stores about EFS and ZDR customers

Several rules for offering Enterprise Frontier Safeguards (EFS) on Claude Platform turn into columns in a platform's own database. The tables below are an illustration, and their names are not API fields.

```sql
CREATE TABLE eligibility_check (
  customer_id TEXT,
  criteria    TEXT,
  checked_on  DATE,
  result      TEXT
);

CREATE TABLE profile_role (
  customer_id     TEXT,
  user_profile_id TEXT,
  role            TEXT  -- 'internal' or 'downstream'
);

CREATE TABLE zdr_status_poll (
  user_profile_id TEXT,
  polled_at       TIMESTAMP,
  efs_status      TEXT
);
```

`eligibility_check` serves a platform whose criteria Anthropic approved in writing. Such a platform applies them before anything else and records the criteria, the date and the result. A failing row triggers a second lookup, in Anthropic's eligibility list.

`profile_role` exists for a customer who serves Claude to customers of its own. Onboarding can give EFS only to that customer's internal use, so an eligible customer who wants it identifies the internal requests. The customer then has two user profiles, and the platform must record which is which. The internal profile, set up by the onboarding steps for that use only, travels through a workspace with EFS on. The other travels through the workspace without EFS, and all downstream customers behind it count as a single customer without EFS. A question about EFS for those downstream customers belongs with the Anthropic account team.

`zdr_status_poll` holds scheduled readings for customers who get zero data retention (ZDR) instead of EFS. ZDR has its own terms and workspace but shares the EFS mark, so the value comes from `programs.efs.status`. The schedule matters because Anthropic can decline or withdraw ZDR while the ZDR workspace might go on serving the customer without an error.